**Fields of a finding in `ReportFindingsOutput.findings`**

`ReportFindingsOutput.findings` is the array of findings that the `ReportFindings` tool returns in the TypeScript Agent SDK (Claude Code v2.1.196 or later). Every element has three required strings: `file`, `summary` and `failure_scenario`. Six more fields are optional: `line`, `short_summary`, `category`, `severity`, `verdict` and `outcome`. The last three accept only fixed sets of values, as the type shows.

```typescript
findings: Array<{
  file: string;
  line?: number;
  summary: string;
  failure_scenario: string;
  short_summary?: string;
  category?: string;
  severity?: "important" | "pre_existing" | "nit";
  verdict?: "CONFIRMED" | "PLAUSIBLE";
  outcome?: "fixed" | "skipped" | "no_change_needed";
}>;
```